**Q: After deleting a project through the Claude Compliance API, I see both `id` and `claude_project_id` in the reply. I believe they always match and that `claude_project_id` is the one to use going forward. Can you confirm?**

Confirmed on both counts. A project deletion returns a `ProjectDeleteResponse`, in which `claude_project_id` holds the ID of the Claude project that was deleted. The `id` field always has the same value, but it is deprecated in favor of `claude_project_id`, so read the latter.

The response has one more field, `type`, a constant string that confirms the deletion. Its value is `"claude_project_deleted"`, which is also the default, and the field is marked optional. The request that produces this object is `DELETE /v1/compliance/apps/projects/{project_id}`.